# Code review: keeping a live conversation running on Claude Sonnet 5.6

The pull request under review changes a Messages API agent whose conversations last many turns. It renames an MCP connector server and cleans up a strict tool's schema. These are the relevant old values:

```text
MCP server name:      localhost:8080
Strict tool property: {"type": "string", "nullable": true}
```

**Comment 1: the rename is justified but incomplete.** The colon is an unsupported character, so Claude Sonnet 5.6 answers with a 400 error that spells out the naming limits. It does the same for empty or overlong names. The new name, `example-mcp`, is fine, since short names of ASCII letters, digits, hyphens and underscores are accepted. The patch changes only `mcp_servers`, though. Apply the name in `tools` too, and in the `server_name` of each `mcp_tool_use` block replayed in the history.

**Comment 2: convert `nullable` to standard JSON Schema.** Most nonstandard keywords return a 400 error with strict tools or structured outputs on this model. Use `{"anyOf": [{"type": "string"}, {"type": "null"}]}` for this property.

**Comment 3: both changes are edits.** Rewriting replayed blocks alters earlier turns, and changing a tool's schema mid-conversation is counted as an edit too. For affected conversations, send the `thinking-binding-controls-2026-08-01` beta header and keep this setting until they end:

```json
{
  "thinking": {
    "type": "adaptive",
    "block_binding": { "prefix_mismatch_behavior": "drop_block" }
  }
}
```

The API then drops the failing thinking blocks and reports them in the response's top-level `input_transformations` array. Please treat this as a stopgap, because dropping blocks can raise output tokens.